**We're listing every spot where a GitHub secret gets passed in our Claude Managed Agents setup, which mounts a repo and also uses GitHub's MCP server. How many are there?**

There are two. The first is the `authorization_token` on the `github_repository` session resource, the entry that mounts the repository. The second is the GitHub MCP server credential, which is held in a vault (the Managed Agents store for MCP credentials) and attached to the session through `vaultIDs`. The agent's own MCP server declaration carries no auth.

Both spots appear in this Anthropic PHP SDK call:

```php
$session = $client->beta->sessions->create(
    agent: $agent->id,
    environmentID: $environment->id,
    asyncTools: ['type' => 'enabled'],
    vaultIDs: [$vault->id], // vault with the GitHub MCP credential
    resources: [
        [
            'type' => 'github_repository',
            'url' => 'https://github.com/org/repo',
            'mount_path' => '/workspace/repo',
            'authorization_token' => 'ghp_your_github_token', // token on the resource
        ],
    ],
);
```